**Approving `billing:attribution` a second time (Claude Platform Linked billing, beta)**

When a connection between your user profile and a customer's Claude organization holds the `billing:attribution` scope alone, and the customer approves `billing:attribution` again, the connection is kept. The code exchange responds with the connection ID that the connection already had, together with a new access token. Your back end's job afterward is to store that new access token, since the ID hasn't changed.